**I copied a tunneled URL ending in `/mcp` for our FastMCP server. Now I'm adding a second server built on another framework. Where in the tunnel settings do I look up its path?**

Look in that server's documentation instead. For MCP tunnels on Claude Platform (research preview), the proxy, which is Anthropic's routing component running in your network, picks the upstream MCP server by hostname and hands over the request path exactly as it arrived. The path therefore belongs to the server and not to the tunnel.

Your first URL ends in `/mcp` because FastMCP's `streamable-http` transport serves there. A different server might listen at `/` or at a custom path. Build the second URL from the host `<subdomain>.<your-tunnel-domain>` followed by whichever path that server expects.